**My Claude Code session's menu has no project options at all. Am I stuck?**

You can still carry the work over by hand. When a session offers neither **Continue in project** nor **Move to project**, in its sidebar menu or the **Move** submenu, start a project from scratch or open one you already have. A project (public beta) is one ongoing conversation in which Claude coordinates tasks and starts threads for them.

From there you have two routes. One is to describe the session's work in the project conversation. The other is to push the session's branch, add its repository to the project, and tell Claude the branch name. This manual approach is also the one to use on an Enterprise plan.